**EFS customer-owned storage: which platforms, and is it one set of rules everywhere?**

Three platforms, and the rules differ. Customer-owned storage, the part of Enterprise Frontier Safeguards (EFS, currently in beta) that keeps data in a bucket in your own cloud account, is covered for Claude Platform, Claude Platform on AWS, and Claude Models on Google Cloud (Anthropic managed).

What changes between them is which data has to go into your bucket. On Claude Platform, for example, Transcripts (readable copies of prompts and responses) and Safety Cases can go to your bucket but don't have to. On Claude Models on Google Cloud (Anthropic managed), your bucket is required for them. Confirm which platform a workspace runs on before you plan its storage.